Caching, trimmed prompts and batching have already cut what a museum's audio-guide script writer spends on the Claude API, but the bill is still above target. The lead developer drafts a ticket titled "move to a smaller model" and asks for sign-off.

A different test belongs ahead of that ticket. If the current model exposes the effort parameter, `output_config.effort`, she should sweep its levels on the project's eval before considering any model switch. Effort adjusts thinking and tool-call depth while leaving the model in place. She runs the same exhibit briefs at each level that the model accepts with her `thinking` setting, then compares pass rate and cost per completed task. A lower level may reach the target on the current model. Model choice is also a cost-for-capability tradeoff, and it comes up for testing after the effort results are in.